`feature-risk-assessment` is one of the skills that the `launch-review` skill hands work to in the product-legal plugin of Anthropic's claude-for-legal GitHub repository. During a launch review, Claude is told to spawn a deeper assessment through it whenever a finding is complex enough to need a document of its own. The `launch-review` instructions give two examples of such a case: a novel AI feature and a children's product.